Resending Create a version after a failure in the Claude Platform Plugins API is the last step of the stored-upload check. Take it only when you have listed the plugin's versions and none of the newer ones is yours. Even then the resend is not free of risk. The first attempt may turn out to be stored after all, and the plugin then holds two identical versions. A single version cannot be deleted.